**Telling whether Claude declined a structured output request**

When Claude declines a request made through the Claude Agent SDK, the run can still end with `subtype: "success"` while delivering no validated output, leaving `structured_output` as `None` (Python) or `undefined` (TypeScript). Application code should count that result as failed, and it can separate a declined request from the other known cause, an unsatisfiable schema, by inspecting one value on the result message. A declined request is identified by a `stop_reason` of `"refusal"`.